Diego's bill-splitting bot crashes whenever someone asks to divide a total among zero people. His arithmetic function, which Claude calls as a custom tool through the Claude API, throws an exception and the script dies before Claude hears back.

The Python `calculate` function in the Claude Cookbook calculator recipe (April 3, 2024) avoids this by turning failures into a return value:

```python
try:
    result = eval(expression)
    return str(result)
except (SyntaxError, ZeroDivisionError, NameError, TypeError, OverflowError):
    return "Error: Invalid expression"
```

Five exception types are caught: `SyntaxError`, `ZeroDivisionError`, `NameError`, `TypeError` and `OverflowError`. In each case the string "Error: Invalid expression" is returned, so it becomes the tool result sent to Claude. Diego should keep the error handling but replace `eval`, which the recipe uses only for demonstration; it suggests `ast.literal_eval` or a math parser in production.